**The Claude Desktop environment picker and SSH connections from two sources**

The environment picker in Claude Desktop, where users choose where a Code session runs, combines pre-configured SSH connections from two places: `sshConfigs` in Claude Code's managed settings and `sshConfigs` in the Claude Desktop configuration. Connections from both appear. If an entry in one place shares its `id` with an entry in the other, the picker displays the entry from the Claude Desktop configuration.